An application security engineer already runs long-established testing methods and asks whether firms working with AI build new tools or improve the old ones. Trail of Bits describes doing both. In its listing on Powered by Claude, Anthropic's directory of businesses that use Claude, the company says it develops custom tools targeting specific vulnerabilities. It also says it improves traditional security tools, and it names three: fuzzing (testing software by feeding it unexpected input), rules-based analysis, and secure software configurations. The same listing states that Trail of Bits uses Claude to enhance program analysis for security and vulnerability research in source code. The engineer's answer, on the company's own account, is that purpose-built tools and upgrades to familiar ones sit side by side.